The Python support bot at a custom T-shirt printer has its model name typed in three places and a long description of the pricing function pasted inside the API call. Every change means hunting through the code.

Anthropic's car insurance support chatbot keeps both in `config.py`. The model is a constant, and the tools (functions that Claude can ask the application to run) form a Python list of dictionaries, each with `name`, `description` and `input_schema`. Adapted for the print shop:

```python
MODEL = "claude-opus-5-6"

TOOLS = [
    {
        "name": "price_shirts",
        "description": "Calculate the price of a shirt order. Returned value is the order total.",
        "input_schema": {
            "type": "object",
            "properties": {
                "quantity": {"type": "integer", "description": "The number of shirts."},
            },
            "required": ["quantity"],
        },
    }
]
```

The list reaches Claude through the `tools` parameter of `messages.create` in the Anthropic Python SDK, with `IDENTITY` as the persona prompt:

```python
response = self.anthropic.messages.create(
    model=MODEL,
    system=IDENTITY,
    max_tokens=max_tokens,
    messages=messages,
    tools=TOOLS,
)
```

Anthropic's own list holds one entry, `get_quote`.